**Where Claude Agent SDK examples are kept**

A developer looking for Claude Agent SDK examples first decides between a whole working application and a guided walkthrough, because the two are stored in different places. Anyone who wants a complete project that runs should go to Anthropic's GitHub repository `claude-agent-sdk-demos` (github.com/anthropics/claude-agent-sdk-demos). Someone who would rather be led through a Python recipe will find the Agent SDK recipes in the Claude Cookbook.